**Writing an error handler for Claude file requests**

Branching on the status code alone separates only some Files API failures. A nonexistent or inaccessible `file_id` arrives as 404, and a file exceeding 500 MB arrives as 413, so those two are easy to recognize. The other common errors look alike by status: a full 1 TB organization quota, a bad file name, content too big for the context window, a download of uploaded content, and a mismatch between file type and block type, such as an image in a `document` block. Each of these five comes back as HTTP 400.